**Claude Code: available interfaces**

Claude Code is not limited to its terminal CLI. It is available on the web at claude.ai/code and as a desktop app. For editors, it is available in VS Code and in JetBrains IDEs. For CI/CD, it works with GitHub Actions and with GitLab. The terminal is one interface among these.